**Ticket: "Claude call from the dispatch scheduler sometimes misses its 3-second cutoff"**

**Report.** Our scheduler calls the Claude API to rank delivery slots and abandons the call after three seconds. The median looks fine. We timed 40 tasks and got a p99 of 2.8 seconds, yet timeouts continue.

**Response 1: the median is the wrong statistic here.** In `/claude-api latency-optimize`, p50 is the typical request, with half faster and half slower. It is the default, with no target, only when nobody has raised slow outliers, a deadline or a target. Your scheduler is a machine caller with a deadline, so the wait that usually matters is the whole call at a high percentile, compared against that deadline. The choices are p90, the slowest 1 in 10, and p99, the slowest 1 in 100. Had this been an overnight job with a finish time, the measure would be the whole job's wall-clock time at production's concurrency.

**Response 2: the 2.8 figure is a hint.** A p99 needs many tasks to be measured reliably, and a few dozen cannot establish it. If you choose p99, the workflow uses that choice and says plainly what the data can and cannot show.

**Response 3: the cutoff may conflict with your limits.** If three seconds cannot be met within your cost and quality limits, the workflow says so and shows what relaxing each limit would buy. Those gains are measured where the testing budget allowed and labeled as estimates otherwise. Relaxing a limit is your decision, and the workflow never does it for you.